Amara's team just changed its card components, and she fears they must now maintain brand rules in two places or regenerate everything in their prototyping tool. In Bolt, the StackBlitz app builder, a generated design system appears as a browsable library of all the company's components, sections and pages in one place. StackBlitz deliberately did not make Bolt the source of truth for a company's design system, so Amara's team keeps making changes on its own end. After an update there, the team returns to Bolt and reindexes, and Bolt's design system agent, built on the Claude Agent SDK, performs an incremental update.